**How long can an MCP server stay silent in Claude Code, and can I switch that limit off?**

The default depends on the transport. A network MCP server gets 300000 ms (5 minutes) without a response or progress notification before the tool call aborts, and a stdio server gets 1800000 ms (30 minutes); stdio servers were exempt before v2.1.203. `CLAUDE_CODE_MCP_TOOL_IDLE_TIMEOUT`, available from Claude Code v2.1.187, overrides both defaults:

```bash
export CLAUDE_CODE_MCP_TOOL_IDLE_TIMEOUT=600000
claude
```

A value of `0` disables the idle check. Other values below 1000 are raised to one second. There is a ceiling too: the value is capped at the effective `MCP_TOOL_TIMEOUT`, the overall limit for a tool call, so a larger number doesn't lengthen the window beyond that. IDE servers and SDK in-process servers have no idle check.